A direct `tar` copy is the optional backup step, on Linux, during full-disk recovery in self-hosted Claude Managed Agents on Docker Compose. It reads from the session volume's mount point and writes to a file on another disk, because copying through a container fails when the disk is full:

```bash
(umask 077 && sudo tar \
  -C "$(docker volume inspect -f '{{.Mountpoint}}' <volume-name>)" \
  -cf - . > <file-on-another-disk>)
```

Make the copy before you run `docker volume rm <volume-name>`, which permanently deletes the volume's files.